**If I list our plugin in the repo's Claude Code settings, everyone gets it automatically on clone, right?**

Not quite. The committed `.claude/settings.json` can register your plugin marketplace (the place your team's plugins come from) and enable a plugin from it:

```json
{
  "extraKnownMarketplaces": {
    "acme-tools": {
      "source": { "source": "github", "repo": "acme-corp/claude-plugins" }
    }
  },
  "enabledPlugins": {
    "code-formatter@acme-tools": true
  }
}
```

Two steps remain for each teammate. The `extraKnownMarketplaces` entry takes effect only after that person trusts the repository folder itself; trusting a parent folder isn't enough. And `enabledPlugins` doesn't remove the install step: a plugin that comes from an external source, such as a GitHub repository, still has to be installed once by each person.